Two colleagues at a language school disagree about their Bing ads. One believes that a new landing page would bring more enrollments, and the other blames the audience that the ads reach. Their manager wants a fair test planned on paper, with nothing going live yet. The `microsoft-ads-experiments` skill fits that request. Included in the Microsoft Ads Optimizer plugin by Automations.app, found in the Claude marketplace, it designs controlled Microsoft Advertising experiments. The experiments can test bidding, messaging, landing pages or targeting, so both colleagues' ideas fall within its range. The skill produces the design without launching any campaign, which meets the manager's condition. It is one of the plugin's 11 agent skills, all of which are read-only.